**Q: So with Anthropic's earnings-analysis skill, citing sources isn't optional polish, it's required for every number? That's how I read it, anyway.**

You read it correctly. The skill's best-practices guide, in the earnings-reviewer plugin of the GitHub repository anthropics/financial-services, marks its citations checklist as mandatory, and it lists missing citations as a common mistake because every number in an earnings update needs a source. Every figure cites a specific document by name and date, and every table cites a specific document. Page numbers or slide numbers are included where applicable. A quotation from management must give both the speaker's name and the document it came from.